A DevOps engineer is choosing where Claude should watch for alerts. One candidate is a channel that fills with warnings all day, nearly all of which the team scrolls past. Adding it feels thorough.

The `templates/routines.md` file in Anthropic's oncall-kit advises against it. According to the template, the one thing the user controls that dominates cost is which channels the alert-watch routine covers. That routine is event-driven: a new alert in a watched channel sets off a triage, and silence costs nothing. The kit's rough anchor for a single triage is about 30–100k tokens, an order-of-magnitude figure that depends on the model and stack.

The template's advice is not to watch high-volume channels whose alerts are rarely actionable, and to "fix those alerts first." The engineer leaves the noisy channel out of the routine and works on its alerts before reconsidering it.